A university researcher is budgeting a large trial across many hospitals and asks whether she must set up an outside panel to watch patient safety, or whether her own team can do it.

That panel is a data and safety monitoring board or safety monitoring committee (DSMB/SMC). The clinical-trial-protocol skill in Anthropic's anthropics/healthcare repository, in its guidance for protocol Section 10.6, says one is required for high-risk studies with mortality or morbidity endpoints, serious toxicities, vulnerable populations, blinded trials with interim analyses, large multi-site trials, and NIH-funded studies (risk-based). Her large multi-site design is on that list. The guidance says a DSMB is not required for low-risk, short-duration, small studies with internal monitoring. Where there is no DSMB, the medical monitor or sponsor carries out internal monitoring with periodic safety review, and the institutional review board (IRB) reviews at continuing review.